The `inferenceBedrockSso*` keys configure AWS SSO for Bedrock in Claude Desktop on 3P (third-party). There are four: `inferenceBedrockSsoStartUrl` is the "AWS SSO start URL", `inferenceBedrockSsoRegion` is the "AWS SSO region", `inferenceBedrockSsoAccountId` is the "AWS SSO account ID", and `inferenceBedrockSsoRoleName` is the "AWS SSO role name". They are managed-configuration keys in the Connection category, and each also works with the Admin Console.